**Q: I'm building tokens for the Zoom Cobrowse SDK from the Zoom plugin's example. I remember that customers get role 1 and agents get role 2. Is that right, and what else goes in the token?**

That's right: in the customer support co-browsing guide of the Zoom plugin (anthropics/knowledge-work-plugins), `role_type` is 1 for a customer and 2 for an agent. The JWT payload has six fields in total. `app_key` comes from the environment variable `process.env.ZOOM_SDK_KEY`. `role_type`, `user_id` and `user_name` are filled from the `role`, `userId` and `userName` values in the token request. `iat` and `exp` hold the issue time and expiry.

```javascript
const payload = {
  app_key: process.env.ZOOM_SDK_KEY,
  role_type: role,  // 1 = customer, 2 = agent
  user_id: userId,
  user_name: userName,
  iat,
  exp
};
```